`stop_reason: "tool_use"` is what the Claude API returns, and not `"pause_turn"`, when Claude calls a server tool and a client tool in one group of parallel tool calls. Anthropic runs server tools such as `web_fetch`. Client tools are run by your code, whether user-defined or Anthropic-schema tools such as the Bash tool. The API skips running the server tool for now and returns immediately. The `content` includes the `server_tool_use` block and the client `tool_use` block, with no result block for the server tool.